# Troubleshooting: a custom Claude skill used for the wrong job

A custom skill is a folder with a `SKILL.md` file of instructions, plus optional scripts and reference files, in the format set by the Agent Skills specification (agentskills.io/specification). Claude loads it when a task matches its description. That loading rule explains the first case below, and the other two come down to choosing the right tool.

**"I put my standing instructions in a skill, but they don't show up in every conversation."**
A skill isn't always active. It loads only for tasks that match it, so an unrelated request leaves it out. Move instructions meant for every conversation into your personal preferences or project instructions.

**"I'm building a skill for something that I need done today and never again."**
A one-off task doesn't call for a skill. Tell Claude what you want directly in the conversation.

**"My issue tracker is connected, but I keep telling Claude how our team uses it."**
Here a skill is the missing piece. A skill can teach Claude how your team works with a tool that you've connected. For an issue tracker, it can say which project receives new issues, which labels to apply and which template to follow. Write those conventions as the instructions in `SKILL.md`, and describe the filing task in the `description` so that Claude loads the skill when a request matches.